**TypeScript shop here. Is the CLI our only option for a worker that handles memory?**

*We self-host Claude Managed Agents sandboxes and would prefer a library over shelling out to `ant`.*

You have a library option. The worker is the process that downloads memory stores into your sandbox and syncs changes back, and two kinds can mount stores. One is `EnvironmentWorker`, which ships in the TypeScript SDK and also in the Python and Go SDKs. The other is the `ant` CLI, provided it is version 1.33.0 or later. For your team, `EnvironmentWorker` in TypeScript satisfies the requirement. If any of your hosts do run the CLI, check that they are on at least 1.33.0. Memory stores in self-hosted sandboxes are a beta feature of the Claude API.